An IT director whose divisions reach Claude through different clouds is working out which of them could get cross-request misuse detection while keeping zero data retention.

Anthropic's Enterprise Frontier Safeguards (EFS) is in public beta for eligible enterprise customers, for their organization's internal use only. It is offered on the Claude Platform, Claude Platform on AWS, Amazon Bedrock and Claude on Google Cloud. As of the November 23, 2026 announcement, support in Microsoft Foundry was described as coming soon. Organizations with HIPAA readiness turned on can't get EFS.

Her check therefore has four parts: whether the company is an eligible enterprise customer, whether the use is internal, which platform each division uses, and whether HIPAA readiness is turned on.